**No compaction inside a tool round**

A tool round runs from the assistant turn containing a `tool_use` block until the matching `tool_result` is sent. Compaction must not take place within that span in a Claude API conversation on a model with preserved thinking, such as Sonnet 5.5+ or Claude Fable 5.2. The assistant turn that is still waiting for its result goes back to the API with its thinking intact.